**When deliveries start for `anthropic_beta_organization_webhook`**

`anthropic_beta_organization_webhook` in the Anthropic Terraform provider (public beta) represents an HTTPS endpoint, owned by the organization, that gets a signed request for each subscribed event. Deliveries can start as soon as the endpoint is created. The receiver cannot verify them until the signing secret has been regenerated and stored, which is done with this API call:

```
POST /v1/organizations/webhooks/{webhook_endpoint_id}/regenerate_signing_secret
```